Custom tool definitions on Claude Platform have three components: a name, a description and an input schema. Once the tool is defined, Claude can ask to call it, but Claude does not execute it. Running the tool is the job of the developer's code, which also returns the result to Claude. A currency converter written in your own application would follow this pattern.